On a short break between shifts, a paramedic scrolls through a set of European rental homes and cannot tell which ones deserve a closer look. She has only a few minutes and wants pictures and the complete list of facilities before she messages her partner. The Novasol plugin for Claude, a holiday home search tool in the Claude marketplace, returns matching homes as a ranked carousel and, according to its listing, highlights the standout properties. The purpose of the highlighting is to let her go straight to a property's card. There she can see photos, full amenity lists and booking options. Seeing those options is where the plugin's role stops, because the listing says it does not cover any booking or payment action.